**Why long agent sessions slow down, and what message threads changes**

An agent's conversation grows as it works. A coding agent might make hundreds of requests to Anthropic's Messages API in a single session, and without message threads each of those requests carries every earlier message and tool result again. Once the conversation reaches hundreds of thousands of tokens, resending all of it adds time before Claude begins its response. That wait is called time to first token, abbreviated TTFT.

Message threads, a Messages API feature that Anthropic announced in public beta on November 2, 2026, is aimed at this delay. The agent transmits the conversation a single time, and from then on it transmits only what has been added since the previous turn. Leaving out the repeated history reduces TTFT, which lowers latency for long-running sessions.

The size of the benefit depends on the size of the conversation. According to Anthropic, the more context an agent carries, the more message threads can reduce time to first token.

Two quantities need to be kept apart here: the size of the request and the number of tokens used. Message threads shrinks the first, because each request holds only new material. It leaves the second unchanged, because Claude still reads the full conversation on every turn. Token usage with message threads is therefore the same as without it.